**Q: Two fields in my Claude Platform notes both end in "geo". Are inference geo and workspace geo the same knob at different scopes?**

They control different things, and they are independent of each other. Inference geo decides where model inference runs, request by request. You set it with the `inference_geo` API parameter (supported on Claude 4.6 and later models) or as a workspace default. Workspace geo decides where data is stored at rest and where endpoint processing, such as image transcoding and code execution, takes place. It is configured per workspace in the Claude Console.

In practice, sending `inference_geo: "us"` tells Claude Platform where the model runs for that request and nothing more. For the question of where data is kept, look at workspace geo.